**Changing one of a workspace's rate limits from TypeScript**

Adjusting a single rate limit on a workspace is a POST whose path names both the workspace and the limit. In the Anthropic TypeScript SDK the call leads with the rate limit ID, not the workspace ID, and is named `client.organization.workspaces.rateLimits.update`; the result is a `WorkspaceRateLimit`. Viewing a workspace's limits is a GET that does lead with the workspace ID. That one is `client.organization.workspaces.rateLimits.list`, and it produces a `WorkspaceRateLimitsPageCursor`.

```
// POST /v1/organizations/workspaces/{workspace_id}/rate_limits/{rate_limit_id}
client.organization.workspaces.rateLimits.update(rateLimitID, { ...params })

// GET /v1/organizations/workspaces/{workspace_id}/rate_limits
client.organization.workspaces.rateLimits.list(workspaceID, { ...params })
```